While tidying a Python cleanup function, a developer at an airport-concessions management firm reordered two regular expressions. Now page numbers survive in the lease text that gets sent to Claude for summarizing.

Anthropic's legal summarization example prepares PDFs with `get_llm_text(pdf_file)`, which uses the `pypdf` library and works in a set order:

```python
import re
import pypdf

def get_llm_text(pdf_file):
    reader = pypdf.PdfReader(pdf_file)
    text = "\n".join([page.extract_text() for page in reader.pages])

    # Remove page numbers
    text = re.sub(r"\n\s*\d+\s*\n", "\n", text)

    # Remove extra whitespace
    text = re.sub(r"\s+", " ", text)

    return text
```

The pages are joined with newlines first. Page numbers go next, matched as digits standing between two newlines. Whitespace is collapsed to single spaces last. That final step also replaces newlines, so running it earlier leaves the page-number pattern with nothing to match. Restoring the order above fixes the bug.